**`thinking.display = "updates"` on Claude Managed Agents: possible?**

It isn't available there. A Managed Agents agent has no `thinking` field, and the display setting lives inside that field, so there is nowhere to put it. To see how an agent is getting on in Managed Agents, follow its session events.

The setting belongs to the Messages API alone. There, `"updates"` gives text to progress updates, the short notes that Claude writes between tool calls about what it found and what it does next, while the reasoning blocks stay empty. It is in beta, requires `thinking-display-updates-2026-08-18` on each request, and works on supported models such as `claude-sonnet-5-6`.